**Where Claude for Manufacturing addresses confident wrong answers**

A manufacturing skill can give a confident answer that is wrong, and one cause is described as the single most common: treating missing or old data as if it were a fact about the plant. Anthropic's Claude for Manufacturing plugin, a reference implementation that is not actively maintained, covers this cause in one file shared across the whole plugin. Found in the anthropics/claude-plugins-official repository as `shared/absent-is-not-zero.md`, the file is titled "Absent is not zero, and stale is not current."